**Pairing the start and end of an account migration**

To match the opening and closing records of one personal-account migration in the Claude Compliance API feed (`GET /v1/compliance/activities`), join them on a shared ID, allowing for gaps on both sides. An `account_migration_started` activity may have no completed or failed activity recorded after it, and an `account_migration_failed` activity may have no recorded start. A second attempt after a failure counts as a separate migration under a different ID, so it does not join with the first attempt. The field to join on is `account_migration_id`, whose values look like `amig_...`.